**Q: After I post a spend limit successfully, what comes back? I want to log the useful bits.**

The Claude API's beta Set Spend Limit method (`POST /v1/organizations/spend_limits`) returns a `BetaSpendLimit` object, which describes a cap on metered spend for one scope and period. Its `type` is `"spend_limit"`. An example 200 response looks like this, including an `auto_raise` object that holds `expires_at`, `reverts_to` and `spend_limit_increase_request_id`:

```json
{
  "id": "id",
  "amount": "50000",
  "auto_raise": {
    "expires_at": "2019-12-27T18:11:19.117Z",
    "reverts_to": {
      "amount": "50000",
      "type": "amount"
    },
    "spend_limit_increase_request_id": "spend_limit_increase_request_id"
  },
  "created_at": "2019-12-27T18:11:19.117Z",
  "currency": "USD",
  "is_enabled": true,
  "period": "daily",
  "scope": {
    "type": "user",
    "user_id": "user_01WxYzAbCdEfGhJkMnPqRsTu"
  },
  "type": "spend_limit",
  "updated_at": "2019-12-27T18:11:19.117Z"
}
```

For a log line, `id`, `scope`, `period`, `amount` and `currency` identify the limit.